**Q: New to SPIFFE here. When my workload sends a token to Anthropic's Workload Identity Federation for the Claude API, what identifies the workload? Does it vary by vendor?**

The identifier is the SPIFFE ID, a stable URI that SPIFFE assigns to every workload:

```text
spiffe://<trust-domain>/<path>
```

SPIRE, the open-source reference implementation, issues that identity on demand through the Workload API as a JWT-SVID, which is a signed JSON Web Token. The JWT-SVID spec defines the token's `sub` claim as the SPIFFE ID. The `aud` claim comes from you: the SPIFFE Workload API requires the caller to supply the audience when fetching the token. Because both behaviors are defined by SPIFFE, `sub` and `aud` work the same whichever implementation issues the token.